A video editor asks for subtitles that line up word by word with a two-person interview, while the blog team only wants readable text from the same recording. The developer connecting Zoom Scribe is about to ship without having asked either of them what shape of transcript they need.

The Scribe runbook in the partner-built Zoom plugin for Claude has a step for this, confirming the post-processing contract, which covers what later code expects from the transcript. It asks for two decisions. The first is whether downstream code expects `text_display`, segments or word-level timings. The second is whether channel separation or diarization (telling speakers apart) is required, to be settled before shipping. The developer records word-level timings as the editor's requirement and asks both teams whether the two speakers must be distinguished.